**A Claude Managed Agents session that is `running` but silent**

Silence from a `running` session with async tools can mean that the agent was stopped by a refusal or an error while the scripts it started remain open. Waiting for an explanation may not work, because only an idle event carries a refusal and that idle isn't guaranteed. Sending a `user.message` or a `user.interrupt` can be necessary; the interrupt ends the open scripts. To notice these stops, a Claude Managed Agents client watches `session.error` events and, on each idle, even one with `requires_action`, tests whether `stop_details.type` is `refusal`.